**Q: Why does eval hill-climbing on a Claude app use two agents, one running the loop and one proposing fixes? One agent seems enough.**

The split is what protects your held-out score. Hill-climbing means changing the app round by round and re-scoring it on a fixed eval, usually divided into train cases and held-out test cases. The outer session, which runs the loop, never reads transcripts itself and picks changes by looking at scores only. The analyzer subagent does read transcripts and proposes changes, but everything it is shown comes from train. Since the only role that proposes changes from transcripts never sees test material, no held-out case can leak into an edit. That separation of roles is the data-isolation guarantee.